**Q: If I trim our scope list down to `Mail.Send` alone for mail, can Claude still forward messages?**

No. In the local Microsoft 365 connector for Claude Desktop, `Mail.Send` enables sending mail, sending drafts, and forwarding mail, but the last two also depend on a mail read scope for the pre-send checks. Any one of `Mail.Read`, `Mail.ReadWrite`, or `Mail.Read.Shared` satisfies that. The standard read set already contains a qualifying scope, but once you fill in the `scope` field the connector requests exactly your list (plus `User.Read` and `offline_access`). List a mail read scope next to `Mail.Send`, and consent both on the app registration.